**When the short login URL fails in Claude Code**

If the short login URL that Claude Code gives you shows an error, you can have it print the complete URL instead. The same option serves a script that pulls values out of the login URL. On Claude Code v2.1.330 or later, the switch is the environment variable `CLAUDE_CODE_FULL_SIGN_IN_LINK` with the value `1`, placed either in the shell or in user settings. In Windows PowerShell:

```powershell
$env:CLAUDE_CODE_FULL_SIGN_IN_LINK = "1"
claude
```